**Sign-in requirement for Claude Code cloud sessions**

Claude Code cloud sessions need a claude.ai sign-in. A Console sign-in does not give access to them. Two errors state the requirement:

```text
Cloud sessions aren't available with this Console sign-in. They need a claude.ai sign-in.
Cloud sessions need a claude.ai sign-in
```

The first names the Console sign-in as the reason cloud sessions are unavailable, and the second states only which sign-in is needed.